**Give me the big picture: what does linking a cloud account to Anthropic involve, start to finish?**

The job has three parts, and they apply to an AWS account, a Google Cloud project or an Azure subscription:

1. **Identify** the account in Anthropic's Verification Portal.
2. **Grant verification access.** An admin of the cloud account runs a short setup in that cloud.
3. **Verify** the link back in the portal.

What you end up with is a linked cloud account. You can't unlink it yourself, and you can't move it to another Anthropic organization yourself. For that reason, check which organization you're signed in to before you enter the account's ID.